A 400 error can appear when an existing computer use integration built on `computer_20250124` or `computer_20251124` is pointed at Claude Opus 5.5 on the Claude API. That model is among those that reject earlier versions of the computer use tool. Migrating the integration to the toolset resolves the version mismatch, and the declaration to put in `tools` is the following:

```json
{"type": "computer_toolset_20260801"}
```